**Sending Cowork activity to an OpenTelemetry collector**

Administrators who want members' Cowork activity in their own OpenTelemetry collector can export it there. This export isn't part of the plugin availability settings, where Owners of Claude Team and Enterprise organizations mark plugins as hidden, available to install, installed for everyone, or required. It is a separate organization control called monitoring.